**403 `permission_error` from Claude Platform on AWS, and the message mentions `sts:TagGetWebIdentityToken`. Never heard of it. What now?**

The principal making the call hasn't been allowed that AWS STS action. Claude Platform on AWS requires two STS permissions from every caller, `sts:GetWebIdentityToken` and `sts:TagGetWebIdentityToken`, and when either is missing, the 403 message names the action that was denied. Add the named action to the principal's IAM policy, then check that the other one is present too.

Adding more `aws-external-anthropic` actions won't clear this error, because requests fail on the STS check even when those actions are granted. Changing the authentication method won't help either, since SigV4 callers and API key callers need the same two STS actions.